A contractor's project has ended, and Leila, an operations developer, wants her Go cleanup job to look up one particular credential, edit it if the work is extended, or remove it if not.

Three beta methods in the Anthropic Go SDK act on a single credential of a Claude Tag bundle. `Get`, `Update` and `Delete` on `client.Beta.Organization.ClaudeTag.Bundles.Credentials` each take a context, a `credentialID` string and a params struct. They send GET, POST and DELETE respectively to `/v1/organizations/claude_tag/bundles/{bundle_id}/credentials/{credential_id}`.

The return types differ. `Get` and `Update` give back `*anthropic.BetaClaudeTagBundleCredential`, whereas `Delete` gives back `*anthropic.BetaClaudeTagDeletedBundleCredential`, so Leila keeps the delete result in its own variable. With `client` as her SDK client and both params structs filled in:

```go
var get anthropic.BetaOrganizationClaudeTagBundleCredentialGetParams
credential, err := client.Beta.Organization.ClaudeTag.Bundles.Credentials.Get(ctx, credentialID, get)

var del anthropic.BetaOrganizationClaudeTagBundleCredentialDeleteParams
deleted, err := client.Beta.Organization.ClaudeTag.Bundles.Credentials.Delete(ctx, credentialID, del)
```